Claap is a plugin listed in the Claude marketplace that brings a user's sales context into Claude. Once it is added, the user can put questions to Claude about any deal, any call or any objection a customer has raised. Claap's listing states that the reply is a sourced answer and that it arrives in seconds. The listing sums up the idea with the line "Your sales context, inside Claude."